**Writing a least-privilege IAM policy for CMEK on Claude Platform on AWS. What covers registering a key, looking at keys, and choosing one from a list?**

For customer-managed encryption keys (CMEK), each of those tasks maps to actions on the IAM principal you sign in with:

| Task | IAM actions |
| --- | --- |
| Add a key | `aws-external-anthropic:RegisterKey` |
| View keys | `aws-external-anthropic:ListKeys` and `aws-external-anthropic:GetKey` |
| Pick the key from a list (optional) | `kms:ListKeys` and `kms:DescribeKey` |

Watch the prefixes, since `ListKeys` appears under two of them. Viewing keys uses the `aws-external-anthropic:` action, while the optional list picker uses the `kms:` action. Signing in and attaching a key to a workspace need their own separate permissions.